Closing or reloading the task pane of Claude for Excel, PowerPoint, Word, or Outlook before a turn finishes does not always lose that turn's trace. The add-in marks the open spans with an error status, ends them, and sends them to the organization's custom OpenTelemetry collector, starting with the span that holds the prompt. This is best effort only. If the Office app gives the add-in no notice of the close, the collector gets nothing. A model call made by a tool and an unfinished upload also stay unsent, because their spans, `agent.subagent_stream` and `file.upload`, are never ended.